**The placeholder key nobody changed**

During a hackathon, a municipal parks team copied the example settings for self-hosted Claude Managed Agents and launched a trail-conditions bot. The bot became permanent, and the line holding the server's API key was never edited. It still reads:

```
<pick-a-strong-server-api-key>
```

That string is the sample server API key. It's publicly known, so it isn't a secret for this deployment or any other. Version 0.20.0 doesn't start with it.

The parks team runs 0.17.0, and any deployment upgrading from 0.17.0 or earlier has to replace the sample key. The team does this while preparing its settings for the new release, because a leftover sample key would keep the 0.20.0 server from starting during the maintenance window.